Multi Round-Trip Requests, from Model Context Protocol (MCP) proposal SEP-2322 (created 2026-02-03), is intended as a generic mechanism for handling any server-initiated request in the context of any client-initiated request. For clarity, the proposal uses tool calls as a stand-in for client-initiated requests, and what it says about them applies equally to, for example, resource or prompt requests. Likewise, elicitation requests stand in for server-initiated requests, and those examples apply equally to, for example, sampling requests.